**Tunnel page in claude.ai has no Connect tokens section. Can I still use the Claude Enterprise MCP tunnel diagnostic commands?**

That depends on your release. A tunnel page without a **Connect tokens** section marks a research preview tunnel, and so does a **Beta** badge or a **Beta token** on the page. For such a tunnel, the steps for checking the connection, testing with a tool call, and locating a failed request are valid only when the install runs release 3.0.0 or later. If your release is older than 3.0.0, you have two paths: follow the procedure for upgrading from research preview, or get in touch with your Anthropic account team.